The `task4_charts/` folder supplies the images that Anthropic's initiating-coverage skill inserts into Company 101, the company background on pages 6-17 of the report. The files are `chart_05_company_overview.png`, `chart_06_company_timeline.png`, `chart_07_org_structure.png`, `chart_08_product_portfolio.png`, `chart_09_customer_segments.png`, `chart_10_market_size_evolution.png`, `chart_11_industry_trends.png`, `chart_15_TAM_sizing.png`, `chart_16_competitive_positioning.png` and `chart_17_market_share.png`. Each is placed 6 inches wide, except the org structure and market share charts, which are 5 inches wide.